**Q: In the Claude Cookbook's Docker and Modal deployments of the Claude Agent SDK research agent, does every conversation get its own container?**

No. In the "Hosting your agent" notebook, tier 1b (the Python server on Docker) and tier 2 (Modal) multiplex many sessions into one container. The hosting guide lists this as pattern 4, the single-container pattern. A container is the unit of isolation for an Agent SDK agent, with one container being one blast radius, so sessions on those tiers share it. Tier 3 (Kubernetes) exists for the point where sharing stops being acceptable and each session needs its own blast radius. It gets there with pod-per-session routing, sending requests from a gateway through Redis to the session's pod.